**Field guide: three fields that explain a deployment's history**

Three `type` values answer most questions about what a scheduled deployment did. The feature belongs to Claude Managed Agents (beta header `managed-agents-2026-04-01`): a deployment creates agent sessions on a cron schedule, and a deployment run (ID prefix `drun_`) records a trigger attempt.

**`trigger_context.type`, on a run: what started it.** The value is `"schedule"` for a cron firing and `"manual"` for a call to `POST /v1/deployments/{deployment_id}/run`. Both kinds are stored as run records. Only scheduled runs produce `deployment_run.*` webhook events (started, succeeded, failed), so a log built from those webhooks has no manual runs in it.

**`error.type`, on a failed run: why session creation was rejected.** Values include:

- `session_rate_limited_error`: the trigger was rate-limited.
- `environment_archived_error`, `agent_archived_error`, `vault_archived_error`: a resource has been archived.
- `vault_not_found_error`: a vault is missing.
- `unknown_error`.

A further value, `session_creation_rejected_error`, marks a run that couldn't have async tools. That option is turned on with `async_tools: {type: "enabled"}` and changes how a client answers calls. The deployment does not pause on this failure. If it repeats, update the deployment with `async_tools: {type: "disabled"}`.

**`paused_reason`, on the deployment: why the schedule is on hold.** After `POST /v1/deployments/{deployment_id}/pause`, it reads:

```json
{"type": "manual"}
```

When the platform paused the deployment because of an unrecoverable session-creation error, `paused_reason.error.type` carries the same value as the failed run's `error.type`. A run that failed with `vault_archived_error`, for example, leaves `vault_archived_error` there. The field is cleared on unpause, so read it before resuming the schedule.